A kiosk maker has Claude check its menu software overnight. Sometimes the display locks, screen capture throws an exception, and the developer's code only writes it to a log file. Claude never learns why it got no picture.

The computer use tool on the Claude API (`computer_toolset_20260801`) has a defined way to report this. A failed action goes back as a `tool_result` block in a `user` message, with `is_error: true` and a short description:

```json
{
  "role": "user",
  "content": [
    {
      "type": "tool_result",
      "tool_use_id": "toolu_01A09q90qw90lq917835lq9",
      "toolset_name": "computer",
      "content": "Error: Failed to capture screenshot. Display may be locked or unavailable.",
      "is_error": true
    }
  ]
}
```

The `tool_use_id` is the ID of the call that failed, and `"toolset_name": "computer"` appears just as on a successful result. If the call was one of several in the same turn, the later ones are answered as not executed.